Someone reading out a phone number announces whose it is, gives the digits a few at a time, and then says "That's it." A tool call streamed from the Messages API follows the same three stages of opening, filling and closing. The single opening event is `content_block_start`, the filling is done by one or more `content_block_delta` events, and the single closing event is `content_block_stop`. All of them include the `index` of the `tool_use` block that they belong to, as this opening event does:

```json
{"type": "content_block_start", "index": 0,
 "content_block": {"type": "tool_use", "id": "toolu_01",
                   "name": "lookup_project_status", "input": {}}}
```